**Q: Agent Bricks through Claude's Databricks plugin: supported?**

It is, through the `databricks-agent-bricks` skill in the Databricks plugin for Claude. That skill is for creating Agent Bricks, and its description names two kinds. The first is the Knowledge Assistant, abbreviated KA, which handles question answering over documents (document Q&A). The second is the Supervisor Agent, used for multi-agent orchestration and tagged with the abbreviation MAS. A request to build something that answers questions from a set of documents matches the Knowledge Assistant, while a request to coordinate several agents matches the Supervisor Agent.